Links are clickable when other programs print them in Wen's uncommon terminal emulator. In Claude Code, most of them appear as ordinary text, and he copies each address by hand. Oddly, the pull request badge in the footer does open with a click.

That pattern is Claude Code's default behavior. With `FORCE_HYPERLINK` unset, it enables most hyperlinks only when it detects terminal support, while the footer PR or merge request badge and long sign-in URLs are links either way. Wen's terminal supports OSC 8 hyperlinks, the kind of clickable link Claude Code emits, but isn't auto-detected.

Setting the variable to `1` enables them:

```bash
export FORCE_HYPERLINK=1
claude
```

The value lasts for that terminal session. To keep it, Wen adds the `export` line to `~/.bashrc`.